One question, "How do I get coffee out of wool?", has to reach Claude from a dry-cleaning chain's Java back office, its Rust kiosk and its PHP and Ruby web tools. In a Messages API request that question is a user turn, and each Anthropic SDK spells it differently.

Java adds it on the `MessageCreateParams` builder:

```java
.addUserMessage("How do I get coffee out of wool?")
```

Rust creates a `MessageParam` first and gives it to the builder with `.messages([question])`:

```rust
let question = MessageParam::user("How do I get coffee out of wool?");
```

PHP and Ruby pass a list whose entries have `role` set to `user` and a `content` string:

```php
messages: [['role' => 'user', 'content' => 'How do I get coffee out of wool?']],
```

```ruby
messages: [{role: "user", content: "How do I get coffee out of wool?"}]
```

The Java and Rust helpers carry the user role in their names, while PHP and Ruby write it out as data.